On Monday morning, a market researcher opened the Claude desktop app and saw a message naming two of her extensions as turned off. She worried that they had been deleted from her computer.

They are still there. An Owner of her organization had enabled the desktop extension allowlist, the list of permitted extensions that Owners and Primary Owners of Team and Enterprise plans control. Once it is enabled, the Claude desktop app turns off any installed desktop extension that isn't on the allowlist. Those extensions stay installed, and the message lists the ones affected. If she needs one of them, she can ask an Owner to add it to the allowlist. An extension that she installed from the in-app registry then turns back on without a reinstall, while one installed from a file stays off.